Balyasny Asset Management tests each new AI model on thousands of real-world financial tasks with verifiable outcomes, drawn from equities, macro and commodities. It does this rather than rely on general benchmarks or isolated demonstrations. Chief AI Officer Charlie Flanagan said in September 2026 that the firm invested in these evaluation systems years ago, that they have allowed data-driven decisions about model choice and routing, and that he thinks all enterprises should make the same kind of investment.